**Which endpoint does a Voyage AI key from Atlas use?**

The right destination for a Voyage AI request depends on how the key is scoped. A model API key is created in a MongoDB Atlas project and authenticates calls to Voyage AI models such as `voyage-4`. If yours is tied to a particular geography, send requests to that geography's own endpoint. All other Atlas model API keys, those without a geographic scope, work with the host `ai.mongodb.com`.